A contractor on an expense-tracking app is about to paste a wire-level trace into a public forum to ask why a Claude API call misbehaves. He produced it with the `--debug` flag of the Anthropic CLI (`ant`), which prints HTTP requests and responses to stderr:

```sh
ant beta:agents retrieve --agent-id agent_01... --format json --debug 2> trace.txt
```

Seeing `Authorization` hidden, he assumes that the file is clean, but the redaction is narrow. `ant` redacts only a fixed list of request headers: `Authorization`, `X-Api-Key`, `Cookie` and a few others. Request and response bodies print in full, including prompts, uploaded files and vault secrets. Response headers and other request headers do too, such as a token in `ANTHROPIC_CUSTOM_HEADERS`. He should read through `trace.txt` and remove anything sensitive before sharing it.